**`CLAUDE_GATEWAY_IDP_CONNECT_BY_HOSTNAME`**

`CLAUDE_GATEWAY_IDP_CONNECT_BY_HOSTNAME=1` is an option for Claude apps gateways that Claude Code 2.1.331 added. It works together with the gateway setting `oidc.use_proxy: true`. With both in place, sign-in requests give the proxy the hostname of an `https` identity provider (IdP), and they do so even if `NO_PROXY` is set.

```
CLAUDE_GATEWAY_IDP_CONNECT_BY_HOSTNAME=1
```

```
oidc.use_proxy: true
```